**Where the rules and the cursor sit in a federation rules listing**

Code that parses a list of federation rules from the Claude API has two things to pick out: the rules themselves and the marker that tells it whether more are available. The rules come as an array of `BetaFederationRule` objects under `data`. The marker is `next_page`, which holds either a cursor string or null when nothing remains. These two fields make up the object returned by the beta List Federation Rules endpoint, `GET /v1/organizations/federation_rules`.